**We use message threads for our live agent. Can I reuse the same request bodies in a batch job, or pass them to token counting to estimate size?**

Neither accepts the `thread` parameter. Message threads are a Messages API beta (header `message-threads-2026-08-12`) that stores a conversation server-side, and they don't extend to Message Batches or token counting.

In Message Batches, an item that contains `thread` ends with an `invalid_request_error`, which you'll find in the batch results. A token counting request that contains `thread` gets a 400 error.

To measure a threaded conversation, drop `thread` and submit the full conversation for counting, together with `system` and `tools`. Include those two even though your continue requests leave them out.